Every image on a bike-share operator's Linux hosts comes from an internal registry mirror. The developer who maintains the connection between Claude Enterprise and the dock-status MCP server wants to confirm exactly which build the mirror holds before upgrading.

For MCP tunnels in Claude Enterprise, releases of the tunnel stack are listed with versions and digests in the Releases reference. A version names the release, and a digest identifies exact content, so the developer can compare the mirrored copy with the listed values.

The upgrade needs two sets of outbound connections, both on 443 TCP. Docker reaches `us-docker.pkg.dev` or the operator's own registry mirror during install and upgrade. The cosign tool, used for verification before an install or upgrade, reaches `us-docker.pkg.dev` and `tuf-repo-cdn.sigstore.dev`. A forward proxy set up for the tunnel doesn't carry this traffic, because only the stack's connections to Anthropic use it.